**Telling Claude Desktop on 3P where a design system plugin lives**

A repository of design system plugins has to state what the marketplace is called, who owns it, and which folder holds each plugin. For Claude Desktop on third-party (3P), a Git submodule doesn't qualify as that folder; the plugin must live in the marketplace's own repository. Neither the marketplace name nor a plugin name may contain spaces, and the owner is the company or team. These values go in `name`, `owner.name`, `plugins[].name` and `plugins[].source` of `.claude-plugin/marketplace.json`:

```json
{"name": "acme-brands", "owner": {"name": "Acme"}, "plugins": [{"name": "acme-design-system", "source": "./acme-design-system"}]}
```